**Why cosine similarity shows up in summary evaluation**

*I inherited a test harness for Claude's legal summaries, and it computes a cosine between two vectors for every case. I thought summary metrics just counted shared words. What is this number?*

It is contextual embedding similarity, a metric that looks at meaning instead of word matches. The harness creates a vector representation, called an embedding, of the summary Claude generated and another of the reference summary. It then calculates how similar the two are, and cosine similarity is a common way to do that.

A higher score indicates that the generated summary captures the semantic meaning and context of the reference, even if the exact wording differs. Two summaries that describe the same termination right in different sentences can therefore still score as close.